# Worked example: Anthropic's four-part method for building a Skill

The authors of Anthropic's November 12, 2025 article "Improving frontend design through Skills" argue that language models can often do more than they show by default. Claude, they say, understands design well, but distributional convergence, the pull toward statistically common choices, hides that understanding unless Claude gets guidance. They give one method for any domain with this pattern. Their `<frontend_aesthetics>` prompt illustrates each step.

**1. Identify convergent defaults.** The prompt starts by telling Claude what the problem is before advising on any design dimension. The authors found such high-level context helpful for calibrating outputs.

**2. Provide concrete alternatives.** For color, the prompt says to commit to a cohesive aesthetic, keep it consistent with CSS variables, and look to IDE themes and cultural aesthetics for inspiration. It asserts that dominant colors with sharp accents outperform timid, evenly distributed palettes.

**3. Structure guidance at the right altitude.** This means avoiding both hardcoded detail, like exact hex codes, and vague guidance that assumes shared context. The prompt also guards against a different local maximum, since the authors observed that the model can default to other common choices despite explicit instructions:

```
Vary between light and dark themes, different fonts, different aesthetics. You still tend to converge on common choices (Space Grotesk, for example) across generations. Avoid this: it is critical that you think outside the box!
```

**4. Make it reusable through Skills.** A Skill is a document of instructions that Claude loads on demand. A team can bake in its design system, component patterns or industry-specific UI conventions, which Anthropic says become lasting organizational knowledge that the whole development team can use for consistent quality across projects.